**Q: Our team writes daily standups and I always forget what I did yesterday. Is there anything in Anthropic's plugin repo that could draft one for me from Slack?**

There is. The GitHub repository anthropics/knowledge-work-plugins contains a partner-built Slack plugin, and that plugin has a `standup` command, defined in the file `partner-built/slack/commands/standup.md`. Its description reads "Generate a standup update based on your recent Slack activity." The command is a numbered list of instructions for Claude: look up your Slack profile, search your recent messages, group them into themes, read threads for context, format the update and show it to you for review. The plugin works through the Slack MCP server, so your workspace admin must have approved the MCP integration.